School-portrait season means hundreds of galleries, and a photo studio wants its Python agent on `claude-opus-4-8` to attach images on a lab's website and read order totals with a script.

The SDK's browser toolset (beta) offers `file_upload` and `javascript_exec` for this. Both are off by default and need a `confirm` callable. `MyBrowser` is a driver implementing both; `url_policy` checks `navigate` URLs.

```python
from anthropic.tools.browser import BetaLocalFilePolicy

browser = MyBrowser(
    backend,
    configs={"javascript_exec": {"enabled": True}, "file_upload": {"enabled": True}},
    confirm=make_confirm(),
    url_policy=url_policy,
    file_policy=BetaLocalFilePolicy(
        upload_roots=["/task/uploads"],
        download_dir="/task/downloads",
        expose_download_paths=False,
    ),
)
```

`make_confirm()` is a developer-written factory whose callable returns `True` to run a call or `False` to refuse it. Without a `file_policy`, uploads that give a path or document ID are refused, and `BetaLocalFilePolicy` protects only a browser sharing the SDK process's filesystem. Enable `javascript_exec` only once egress rules limit the browser to the task's hosts.